**Q: Perpetuity growth is the only terminal value method the dcf-model skill allows, isn't it?**

It is the preferred method, but there is a second one. Anthropic's dcf-model skill, in the model-builder plugin of the anthropics/financial-services repository, lists the exit multiple method as the alternative way to value a company beyond the forecast period. It applies a multiple to final-year EBITDA (earnings before interest, taxes, depreciation and amortization):

```
Terminal Value = Final Year EBITDA × Exit Multiple
```

According to the skill, the exit multiple comes from industry comparable trading multiples or from precedent transaction multiples, and the typical range it gives is 8-15x EBITDA.